Claude Opus 4.7 does not support Extended Thinking with a fixed thinking budget. It offers adaptive thinking instead, which makes thinking optional at each step and lets the model decide from context when to think more. The model can answer simple queries quickly, skip thinking where a step does not benefit, and spend thinking tokens where they are most likely to be useful. Anthropic said on April 16, 2026 that adaptive thinking had improved meaningfully in this release and that Opus 4.7 is less prone to overthinking.